`kubectl get runtimeclass runc` lists the Kubernetes RuntimeClass named `runc`, and it serves as a check after self-hosted Claude Managed Agents has been set up for the standard container runtime. Run a session first so that a sandbox starts, then issue the command:

```bash
kubectl get runtimeclass runc
```

In a correct setup, the output shows `runc` as the handler.